**What are the pass/fail thresholds for developability in Binder Gauntlet?**

The developability checks reference of Binder Gauntlet, Anthropic's miniprotein binder design skill in `anthropics/life-sciences`, tells Claude not to make such thresholds up. Its instruction reads: "Report values; compare to reference proteins or controls; do not invent pass/fail cut-offs." A design's numbers are therefore meant to be read beside the same numbers computed for reference proteins or controls. The hydrophobic surface check is one case: the count of free-surface residues with a positive SAP-like score, which marks a net-hydrophobic exposed neighbourhood, is compared with the count for the positive control or reference proteins rather than with a fixed cut-off.